# Pull Request: Confirm Diff Findings by Replaying Captures Against the Claude API

**Why.** Our nightly job compares consecutive captured requests to spot edits that break preserved thinking, the check on models such as Claude Fable 5.2 and Claude Sonnet 5.5 that a replayed `thinking` block follows the same `system`, `tools` and messages that produced it. The comparison alone cannot settle the question. It misses what it cannot see, including media bytes behind a URL and request parts absent from the capture, and it can report changes that the API tolerates. This change replays a test slice and takes the API's response as the verdict.

**What changes.** Each replay is sent with the beta header `thinking-binding-controls-2026-08-01`, and its thinking configuration is normalized in Python:

```python
def normalize_thinking(body):
    thinking = body.get("thinking")
    if not thinking or thinking.get("type") in ("enabled", "between_tools", "disabled"):
        thinking = {"type": "adaptive"}
    body["thinking"] = {**thinking,
        "block_binding": {"prefix_mismatch_behavior": "drop_block"}}
    return body
```

**Notes for reviewers.**

- Captures using `enabled`, `between_tools` or `disabled` become `adaptive`, and captures with no `thinking` key get `{"type": "adaptive"}`. The verdict is unaffected, because the thinking configuration is not part of the compared prefix. On Claude Fable 5.2, adaptive is already what a request without the key runs with.
- `system`, `tools` and `messages` are never modified.
- Some captured conversations switch models partway through. The function leaves `block_binding` on those requests, which is allowed as long as the header is sent and each model in the route accepts the object with the type being sent.